**Request bodies keep ballooning in my design-review chat**

*I logged outgoing Claude API payloads. Turn one included three base64 mockups, and turn twenty, which only adds a one-line question, is even bigger. Is the SDK buggy?*

That is expected behavior. In a multi-turn conversation or an agentic workflow, each request to Claude contains the entire conversation history. A base64 image is embedded in the request body, so your three mockups travel in full on turn two, turn three and every turn after that. Any images added later accumulate in the same way, and both request size and latency can rise significantly as the chat lengthens.

Uploading the mockups to the Files API and referring to them by `file_id` keeps payloads small. That remedy is not available on Amazon Bedrock or Claude Models on Google Cloud (Google managed), which accept base64 sources only.